Marisol, a wedding planner, asks Claude on her laptop to compare a dozen venues, then has to leave for a cake tasting. She expects the work to sit idle until she's back at her desk.

In the unified Claude experience, where chat and Claude Cowork share one conversation, a task begun on web or desktop also appears in Claude Mobile for iOS and Android. From her phone, Marisol can check its progress, answer any questions Claude has, and redirect the work if the couple changes their guest count. She can also start a new task from the phone, and Claude keeps working on it in the cloud.

One condition applies: a task that needs files or apps on her computer requires Claude Desktop to stay open. The unified experience is available on Pro, Max, and Ultra plans, and on Team and Enterprise plans where **Chat and Cowork unified** is turned on.